**Configuring all tools of an MCP server, with per-tool overrides**

A Managed Agents agent on Amazon Bedrock can take one default configuration for every tool from an MCP server (`default_config`) and a list of overrides for individual tools (`configs`). A third attribute, `mcp_server_name`, identifies the server. All three are optional, and the Anthropic Terraform provider collects them in a `tools.mcp_toolset` entry of the `anthropic_beta_bedrock_agent` resource.

```terraform
tools = [{
  mcp_toolset = {
    mcp_server_name = "tickets"
    default_config  = { enabled = false }
    configs         = [{ name = "list_tickets", enabled = true }]
  }
}]
```